A freelance translator pays for her own Claude subscription and wants a say in which model does her work and what level of effort it runs at. She isn't sure whether her plan offers that, or whether a colleague who works under a company account would have the same option.

Anthropic's Claude changelog answered this on December 21, 2026, in an entry titled "You can now choose a model and effort level in Claude Duet." The choice is available on Pro, Max, and Ultra plans. If the translator's subscription is one of those three, she can pick both a model and an effort level for Claude Duet. For a colleague on a Team plan there is one condition: the choice is available only when the organization's settings allow it.